**Decision guide: what Section 6.4 contains for a given trial design**

Protocol Section 6.4, "Measures to Minimize Bias: Randomization and Blinding", has a 50-line target in the clinical-trial-protocol skill, part of Anthropic's anthropics/healthcare repository. The skill gives Claude different content to write for randomized, blinded and open-label designs, so three questions determine what appears.

**Is the trial randomized?** If so, the draft specifies:
- the procedure, such as a computer-generated schedule, permuted blocks or stratified randomization;
- the allocation ratio, for instance 1:1 or 2:1;
- stratification factors where they apply, such as age <65 vs ≥65, disease stage or site;
- the system used: an Interactive Web Response System (IWRS), an Interactive Voice Response System (IVRS) or sealed envelopes.

**Is it blinded?** In that case the draft states who is blinded among participants, investigators, outcome assessors and data analysts. It explains the means, for example a matching placebo of identical appearance, identical packaging and masked labeling. Blinded labels show the study ID and randomization number, all arms receive identical administration procedures, and the draft sets out how blinding is maintained throughout the study.

**Is it open-label?** An unblinded design has to be justified. The skill's example reasons are an objective endpoint that is not susceptible to bias, blinding that is not feasible (a device compared with medical therapy), and regulatory precedent for the indication. The draft then describes bias mitigation through blinded outcome assessment and blinded data analysis.

Drafts produced by the skill are preliminary and do not substitute for professional biostatistician review.